A developer named Hana is writing an MCP server for a photo library. Some of her tools only read albums and others delete images, and she has been writing warnings like "CAREFUL: removes files" into tool descriptions. She asks which standard labels the Model Context Protocol already has.

The standard labels are tool annotations. As listed in the MCP Tool Annotations Interest Group charter of 2026-04-20, the current set has four members:

- `readOnlyHint`
- `destructiveHint`
- `idempotentHint`
- `openWorldHint`

If Hana finds that these four don't express what her photo tools need, that experience is relevant to the Interest Group. One item in its scope is assessing whether this current set adequately serves both server authors and client authors. The group collects real use cases for that purpose, and it can recommend changes, though the specification itself changes only through the SEP process.